**Briefing: UST's Reported Results with Claude**

**The company.** UST is a global digital transformation firm that builds and runs technology for the world's banks, telecoms, healthcare organizations, and manufacturers. Silicon validation, network operations, and claims processing are among the problems it handles at the intersection of software and the physical world.

**The headline numbers.** The UST case study on claude.com reported three results.

- *20,000 associates* were training on Claude worldwide. They included engineers, architects, consultants, and industry specialists. Alongside this training, UST was building specialized teams to deploy Claude for clients.
- *50–70%* was the reduction in chip validation cycle time, achieved with Claude Code running Opus 4.8 on UST's hardware validation platform. UST aims to speed the pipeline up further.
- *4 days to 2 days* was the change in standard validation turnaround with Claude.

The first number measures the size of a training effort that was in progress. The other two measure the speed of validation work.

**The leadership view.** Krishna Sudheendra, UST's Chief Executive Officer, described the purpose of the work in these words: “Combining Claude with UST’s engineering and industry expertise lets us bring industry-specific platforms to market that help clients operationalize AI-led decisions safely and securely.”